# **Connect** outside Code for a plugin's MCP server

**Connect** starts the sign-in to a plugin's remote MCP server outside Code in Claude Desktop on 3P. The user finds the server's row under **Plugins**, clicks its button (for example **Check status**), and then clicks **Connect**. The resulting sign-in applies to tasks, chats, and scheduled tasks in the Claude tab on that device, and it works where Code is turned off. A scheduled task's run still requests approval for the server's tools, as it does for other MCP tools with no `toolPolicy` entry.